**The `~/.claude/` directory and the apps that write to it**

The `~/.claude/` directory is written to by more than the Claude Code command-line tool. The VS Code extension, the JetBrains plugin, and the Desktop app write there as well, and any of them that remains installed recreates the directory the next time it runs. A complete removal of Claude Code therefore follows an order: uninstall all three first, then delete the configuration files. Deleting those files erases all settings, allowed tools, MCP server configurations, and session history.